**Trying one runner before touching forty**

Marta looks after forty machines that run Claude Code cloud sessions for a logistics firm's developers. Her habit is to roll every upgrade out overnight and read the complaints in the morning. These machines are runners in a Claude Code self-hosted environment, a public beta feature for Team and Enterprise plans, and the move to Claude Code v2.1.345 or later calls for a trial first.

She updates a single runner in a test environment and checks three things: that a session can commit, that it can push, and that it can resume. Before updating the rest, she makes whichever changes match her setup. The areas to review are company root certificates, unsaved work, Amazon Bedrock or Google Cloud settings, hooks that block tool calls, and wrapper scripts. Other changes, such as to the sandbox, plugins and permission rules, are in the changelog.